An effort sweep on the Claude Platform compares effort levels, which set how much thinking, tool calling, and self-verification a Claude model does. Each level should run in a separate session. Changing top-level effort in the middle of a session invalidates the prompt cache, the cache of repeated context, and this distorts the comparison between the levels.